**FAQ for admins and IT teams introducing Claude Cowork**

**We are rolling Claude Cowork out to our organization. Where should we begin?**
Two resources are the recommended starting points for admins and IT: the enterprise admin guide and the rollout playbook.

**What will people actually be doing in Cowork?**
They will delegate multi-step work to Claude. In practice that means they set up workspaces, supply context, run task loops, and use plugins. The plugins are used for research, for documents, and for browser tasks.

**Do teams have to use plugins exactly as they find them?**
No. A plugin in Claude can be customized. A team can also build its own plugin from scratch.

**The marketing operations lead asks what Cowork offers her group. What can we tell her?**
One use of Cowork in marketing ops is running a weekly review that preps itself.

**Our legal team has the same question.**
For legal work, Cowork can be used to answer fast questions on past decisions.

**A department head wants a plugin suited to his team before launch. Does that change where we start?**
The starting point for an organization-wide rollout is still the enterprise admin guide together with the rollout playbook. For the plugin itself, he has the two options described above, which are customizing an existing plugin or building a new one from scratch.